**Q: I maintain an MCP client that talks to lots of older servers. An extension we use was promoted to core, so how long is the grace period before we drop it?**

There is no separate sunset period. Under SEP-3392, the Model Context Protocol's Extension Lifecycle process (created 2026-09-25), the cutoff depends on which protocol revisions you support. Call R the released core revision in which the feature became core. For a request declaring a revision earlier than R, the extension still applies, as defined by its final revision.

As long as your client supports earlier revisions, it SHOULD keep advertising the extension identifier, so that a server that does not yet support R can fall back to the extension behavior. A peer stops advertising the extension when it no longer supports any revision earlier than R.